**Do scheduled Claude Tag jobs need their own GitHub setup?**

*Q: We already linked GitHub so Claude can open pull requests from our channels. Now I want a nightly job that checks one of those repos. Do I have to make a second token or connection for it?*

No second connection is needed. Scheduled jobs in Claude Tag, called routines, use the same GitHub connection as interactive work, meaning the requests people make to Claude in conversation. Once GitHub is linked to your Claude organization, an admin has nothing extra to configure for scheduled work to reach GitHub repositories. Your nightly job goes through the connection that your team's conversations with Claude already use.